To get sentiment from Claude as three numbers in JSON, describe a positive, a negative and a neutral score in a tool's input schema and mark all three as required. The allowed range, 0.0 to 1.0, goes into the `description` text of each `number` property. The Claude Cookbook recipe on extracting structured JSON with tool use (April 3, 2024) builds such a tool in Python and calls it `print_sentiment_scores`.

```python
"input_schema": {
    "type": "object",
    "properties": {
        "positive_score": {
            "type": "number",
            "description": "The positive sentiment score, ranging from 0.0 to 1.0.",
        },
        "negative_score": {
            "type": "number",
            "description": "The negative sentiment score, ranging from 0.0 to 1.0.",
        },
        "neutral_score": {
            "type": "number",
            "description": "The neutral sentiment score, ranging from 0.0 to 1.0.",
        },
    },
    "required": ["positive_score", "negative_score", "neutral_score"],
},
```